# Administrator Q&A: deploying `sandbox.credentials` in Claude Code managed settings

Managed settings are the Claude Code configuration that an organization deploys to its developers. The `sandbox.credentials` key declares files (`files`) and environment variables (`envVars`) to protect from sandboxed commands.

**Do managed file entries replace what developers configured?**
No. Claude Code merges the `sandbox.credentials.files` arrays from every settings scope that the session loads. Developers can contribute `deny` entries from any file, while `mask` entries in `.claude/settings.json` and `.claude/settings.local.json` are dropped.

**What does a file entry look like?**
It is an object with a `path` and a `mode` of `"deny"` or `"mask"`, plus optional mask fields. Paths take the prefixes used by the `sandbox.filesystem.*` settings. The array is unset by default.

```json
{ "path": "~/.pgpass", "mode": "deny" }
```

**What happens if I mistype `mode`?**
An entry with an unknown `mode` is stripped, and so is one whose `path` or `name` is invalid.

**What if only a mask field is wrong?**
When the `path` or `name` is valid and the `mode` is `mask` or `deny`, Claude Code keeps protecting the credential by degrading the entry to `deny` until you correct it. An `extract` pattern lacking a capturing group triggers this.

**Does a degraded file entry affect other settings?**
It locks `filesystem.disabled` the way an explicit `deny` entry would. If managed settings themselves turn filesystem isolation off, the degraded entry is not enforced.

**Can one bad entry disable the whole list?**
No. Claude Code warns about each degraded or stripped entry and still enforces the valid ones.